A freelance developer named Tomás is extending the email-agent demo in anthropics/claude-agent-sdk-demos with a small tally of customer complaints. His first draft keeps the numbers inside the code that draws them on screen, so every change to the counting rules means editing display code too.

The demo's UI State and Components System divides that work in two. State management, meaning the data, is kept apart from rendering, meaning the presentation. Actions and listeners update the state, and components visualize it.

Tomás therefore moves the counting into an action or a listener, which reads and writes through its context:

```typescript
const state = await context.uiState.get<MyState>(stateId);
await context.uiState.set(stateId, newState);
```

His React component keeps only the display work. It takes the current data from its `state` prop and renders it, for example as `<div>Count: {state.count}</div>`.